Pluto Security offers an integration with the Claude Compliance API that provides real-time visibility and enforcement across Claude Code, Cowork, and Office Agents. Pluto monitors agent activity and detects risks such as prompt injection and sensitive-data exposure. It also identifies malicious ecosystem components and enforces policies on agent actions, MCPs (Model Context Protocol servers), connectors, and tool usage. The Compliance API, which lets security platforms monitor Claude activity, is available to Claude Enterprise plans and Claude Platform customers.